**How to bring up the second Compose project for a no-gap MCP tunnel change**

These instructions are for a Claude Enterprise MCP tunnel on one Docker Compose host that meets the conditions for the no-gap method, in which a second Compose project starts before the first one stops. Work in one shell in the install's deployment directory.

First, edit the files in `config/` if that is not already done. If the goal is new images, go through "Upgrade to a new release" first, since that procedure sets them.

Next, save the current project's name as `OLD`, generate a name for the second project as `NEW`, and start the proxy by itself:

```bash
OLD=$(docker compose config | sed -n 's/^name: //p'); NEW=mcp-tunnel-$(date +%s)
docker compose -p "$NEW" up -d mcp-proxy && sleep 5 && docker compose -p "$NEW" logs mcp-proxy
```

Look for `mcp-proxy listening` in the output. Without that line, do not go on.

With the proxy listening, start the second project's tunnel client:

```bash
docker compose -p "${NEW:?}" up -d && sleep 5 && docker compose -p "$NEW" logs tunnel-client
```

This log has to pass two tests. It must contain `relay authenticated`, and it must have no `at capacity` line.

If either check fails, or if the tool-call test that follows fails, take the second project down before another attempt:

```bash
docker compose -p "${NEW:?}" down
```